A woman who runs a small pottery studio has had an AI help her build a simple page showing her class schedule. The page works, but it has no address that her students can visit, and she has never set up hosting herself.

Server4Agent, a plugin listed in the Claude marketplace, is aimed at this step. Its listing opens with the line "Publish the apps your AI builds." According to the listing, web pages, sites, APIs, bots and scheduled jobs go live at their own URL on a server that keeps them running. A schedule page is a web page, the first item on that list, so it is the kind of project that the listing says gets its own URL.

She can find the plugin at https://claude.com/marketplace/plugins/server4agent. The "Add to Claude" link on that page opens in a new tab.